Sequential tool calls are how Claude can handle a Claude API request that needs several tools: it first explains what it has to do and then calls the tools one after another. The reminder example in the Claude Academy course "Building with the Claude API" shows this with a doctor's appointment 177 days after January 1, 2050. Claude obtains June 27, 2050 as the target date through `add_duration_to_datetime`, then calls `set_reminder`, which prints "Setting the following reminder for 2050-06-27T00:00:00: Doctor's appointment".